`retries_exhausted` is the `stop_reason.type` value that marks a terminal failure on a Claude Managed Agents `session.status_idle` event. On seeing it, the client breaks out of its event-stream loop and then retrieves the session to check the error state. In the TypeScript SDK (beta namespace), with `stream` being the session's open event stream:

```ts
for await (const event of stream) {
  if (event.type === 'session.status_terminated') break
  if (event.type === 'session.status_idle' && event.stop_reason.type !== 'requires_action') break
}
// after retries_exhausted, check the error state
const s = await client.beta.sessions.retrieve(session.id)
```